Once your own workers on a self-hosted Claude Managed Agents server move past a local experiment, every session gets a separate container, which a spawn script can start. This arrangement follows the standard self-hosted sandbox setup but departs from it in three places. The container never receives the environment key, which opens every session in the environment. It receives the work item's secret, which the server honors for that single session. Its server address has to be reachable from the container. The command that the container then executes is `ant beta:worker run`.